**Q: New to Zoom's SDK here. "Attendee" and "Assistant" both seem to be about entering a breakout room. What's the difference between them?**

The difference is whether an assignment is needed. In the Zoom Windows Meeting SDK, the Attendee role, with the interface `IBOAttendee`, joins the breakout room it has been assigned to, and it can also request help from the admin. The Assistant role, with the interface `IBOAssistant`, can join any breakout room without assignment.

The breakout rooms guide in the partner-built Zoom plugin, part of Anthropic's `knowledge-work-plugins` repository, calls Assistant a minor role. It appears in none of the guide's typical role combinations, while Attendee is typically held by a regular participant along with the Data role.